**Subscription termination in the MCP Events extension**

Subscription termination is the server ending a subscription in the Model Context Protocol Events extension (SEP-3415, created 2026-10-05). It happens when the access of the principal (the identity supplied by the authorization layer) is revoked, or when the event type is removed or changed incompatibly. The signal carries a nested `error` object whose shape is the same in poll, push and webhook modes. For revoked access, an example value is:

```json
{"code":-32024,"message":"Forbidden","data":{"reason":"Access revoked"}}
```